**Q: I came across an MCP server config type with `type: "claudeai-proxy"` in the TypeScript Agent SDK. What's it called and which fields does it have?**

That is `McpClaudeAIProxyServerConfig`. It has three fields, and none of them is optional: the literal `type` of `"claudeai-proxy"`, a `url` string and an `id` string.

```typescript
type McpClaudeAIProxyServerConfig = {
  type: "claudeai-proxy";
  url: string;
  id: string;
};
```

It has none of the optional `headers`, `timeout` or `alwaysLoad` fields found on `McpHttpServerConfig` and `McpSSEServerConfig`. It is also not a member of the `McpServerConfig` union, which consists of the stdio, SSE, HTTP and in-process SDK server configs.